**Artifacts work in chat and Cowork but not in Claude Code**

Users who can make Claude artifacts in chat and Cowork, yet find them unavailable in Claude Code, may belong to an organization with zero data retention (ZDR) for Claude Code. The chat and Cowork artifacts fall outside ZDR coverage in that setup. An organization wondering whether managing its own encryption keys rules out artifacts can use them, since they're available with customer-managed encryption keys (CMEK).